A print-on-demand shop's developer has two terminal tabs open, each signed in to a different AWS account, and a stack to deploy that creates a bucket for Anthropic to write to. Picking the wrong tab would put it in the storefront's account.

The CloudFormation steps for Enterprise Frontier Safeguards (EFS, in beta) customer-owned storage, an Amazon S3 bucket for a workspace's Sealed Safety Data, begin with that check. From the empty folder where the file is saved, run:

```bash
aws sts get-caller-identity
```

If it shows the bucket's AWS account, run the deploy command from the Claude Console's **Connect storage** dialog in that same terminal, exactly as shown. Its values are already filled in. The stack name, `anthropic-storage-<RoleDigest>`, must stay: `RoleDigest` is a 20-character value already in the command, and the template refuses any other name.